**`mcp_server_updated` (McpServerUpdated object) in the Compliance API**

`mcp_server_updated` is an activity type in the feed returned by the Claude API's Compliance endpoint `GET /v1/compliance/activities`. It records that the configuration of an MCP (Model Context Protocol) server was updated. Each record carries an `actor` and identifies the server through two strings, `mcp_server_id` and `mcp_server_name`. The remaining fields are optional: `id`, `created_at`, an `attestations` array of objects, and `organization_id` and `organization_uuid`, either of which may be null. The `type` field defaults to `mcp_server_updated`.